Tomás, a contractor writing an export tool, called the Claude API at `GET /v1/compliance/apps/artifacts/{artifact_version_id}` and searched the JSON for the document a user had written in a Claude chat. He found a title, a size and a hash, but no text, and assumed that something had failed.

Nothing had gone wrong. That compliance endpoint, "Get artifact metadata", returns only metadata for an artifact version and never includes the content body. The text is served by a separate, sibling endpoint, `/content`, and that is the one to call when the words or code of the artifact are needed.

His tool ends up with two kinds of call: the metadata endpoint for the details about a version, and the sibling `/content` endpoint for the artifact text.